**Which numbers tell me how often a Claude refusal left a user with no answer at all?**

Track two counts and watch the distance between them. First, log each refusal, meaning each Messages API response that a safety classifier declined. Second, log each response that a fallback model served, meaning another model took over the request. Alert on the gap between the two.

Error rates can't substitute, because a refusal has HTTP status 200 and isn't included in them. In the Python SDK, the refusal can be detected like this:

```python
import anthropic

client = anthropic.Anthropic()

response = client.messages.create(
    model="claude-opus-5-6",
    max_tokens=1024,
    messages=[{"role": "user", "content": "How do I prevent buffer overflows in C?"}],
)

if response.stop_reason == "refusal":
    details = response.stop_details
    print("refusal", response.model, details.explanation if details else None)
```

Replace the `print` call with your own logging, and keep a separate counter on the path where the fallback model answers.